A contractor asked to produce a minimal C++ Zoom client for Windows needs the overall order of steps. The complete example in the Zoom plugin's Windows message loop guide lays it out. Among its headers are `<windows.h>`, `<zoom_sdk.h>` and `<auth_service_interface.h>`, and it declares `using namespace ZOOM_SDK_NAMESPACE;`. Its `main()` begins:

```cpp
InitParam initParam;
initParam.strWebDomain = L"https://zoom.us";
InitSDK(initParam);

IAuthService* authService = nullptr;
CreateAuthService(&authService);
```

After that, it authenticates while processing Windows messages, exiting with code 1 if authentication fails. It then runs a main message loop and finishes with `CleanUPSDK()`. Messages are pumped in both the authentication wait and the main loop because the Zoom Windows SDK delivers its callbacks through the Windows message queue, and unprocessed messages never reach them.